**Q: I lead a support team and like to know the process before I adopt a tool. When someone runs /customer-escalation from Anthropic's customer-support plugin, what sequence is Claude supposed to go through?**

The customer-escalation skill lays out a seven-step workflow for Claude:

1. Understand the issue.
2. Gather context.
3. Assess business impact.
4. Determine the escalation target.
5. Structure reproduction steps.
6. Generate the escalation brief.
7. Offer next steps.

Step five is conditional, since reproduction steps are written when the issue is a bug. The escalation brief in step six is the structured document that hands the issue to the target team, so the analysis of context, impact and target all comes before it. The final step follows once the brief has been generated.